**Q: Quick check: /help in the SearchAtlas Toolkit also says which SearchAtlas features each command relies on, not only the names?**

Correct. The `/help` command in the SearchAtlas Toolkit, a plugin on the Claude marketplace, is a command reference. It lists all `/searchatlas:*` commands, and it describes which SearchAtlas capabilities each one uses. If you are unsure what part of SearchAtlas a given command draws on, `/help` is the reference within the plugin that pairs every command with those capabilities.